A sixth-grade teacher's school follows one science curriculum, but the lesson file she has carries another company's logo. She wants to know which one Claude will believe. The science reference of the `k12-lesson-differentiation` skill in Claude for Teachers has a rule for detecting the OpenSciEd (OSE) curriculum, and either of two things confirms it.

One is the teacher saying so explicitly, for example "OpenSciEd," "OSE," or "we use OpenSciEd". The other is an uploaded lesson containing OSE structural markers: Driving Question Board (DQB) references, Scientists Circle or consensus model activities, or "What are we figuring out?" framing in the objective.

When the signals differ, the teacher's explicit statement wins over the provided lesson. If she writes "I use OpenSciEd" and the file has any curriculum branding, Claude is told to treat the case as OSE-confirmed.